**Q: New to MCP tunnels in Claude Enterprise. How do I tell whether the setup token is enough, or whether I have to manage certificates myself?**

Use a setup token when none of the reasons for bringing your own certificates applies. Check these four conditions:

- The deployment can have a setup token and access to `api.anthropic.com`.
- The key of the certificate authority (CA) can be in the deployment.
- You aren't deploying with `kubectl apply` or Kustomize.
- Several clusters don't need to share one CA.

When all four hold, pick the setup token. The tunnel stack's setup component then creates and adds the CA, and it issues and renews the server certificate. If any one fails, use your own certificates. A failure on the second or third condition requires your own server certificate specifically.